Branching in Claude Code copies the conversation so far and switches you into the copy, while the original session stays intact. A session is a saved conversation tied to a project directory, so after branching you have two of them that share the same history up to that point. Branch when you want to try a different approach without losing the path you were on. Rewinding within a single session is a separate feature, called checkpointing.